`time` on an Open Cybersecurity Schema Framework (OCSF) 1.6.0 event is a whole number of milliseconds since the Unix epoch, derived from the `created_at` field of an Anthropic Compliance API Security posture activity. Convert the RFC 3339 string to milliseconds and truncate the result. The untouched string is kept as well, in `metadata.original_time`.

```json
"time": 1794495872517,
"metadata": { "original_time": "2026-11-12T15:04:32.517208Z" }
```